**What is dot. in the Claude marketplace, and what is it for?**

dot. is a plugin for collecting feedback on things you make in Claude. It is listed in the Claude marketplace on claude.com under the listing name "leaveadot", at https://claude.com/marketplace/plugins/leaveadot, and the name is written in lowercase with a trailing period. Its tagline reads "Get feedback on anything you build in Claude." According to the listing, you build something in Claude, ask for dot. feedback on it, and Claude produces a review link that other people can open to leave comments pinned to the page. The page has an "Add to Claude" button for adding the plugin.